**Q: Our coding agent already knows some Vuetify from training. When is it worth pointing it at Vuetify MCP?**

The Vuetify MCP listing on the Claude marketplace recommends the server for moments when an agent needs current Vuetify APIs "instead of training-cutoff guesses." It gives four examples. An agent can install a Vite or Nuxt app the documented way. It can look up the props of VBtn. It can migrate a v3 project. And it can pull a v0 (Vuetify0, the headless surface) selection or form primitive before inventing one of its own. In each case the agent queries the official Model Context Protocol server for current information rather than relying on what it remembers.